Music teachers on a lessons platform want to see themselves on screen so that they can check that their hands and instrument are in frame. The platform's developer needs the order of calls that shows a user their own camera.

The Zoom plugin's rendering guide for the Zoom Video SDK for Web, in Anthropic's `knowledge-work-plugins` repository, gives the sequence. The app creates a client and must join the session first. It then gets the media stream, starts capturing video, looks up the current user and attaches that user's video:

```javascript
import ZoomVideo, { VideoQuality } from '@zoom/videosdk';

const client = ZoomVideo.createClient();
let stream;

async function startOwnVideo() {
  // Ensure you're joined first
  stream = client.getMediaStream();
  await stream.startVideo();
  const currentUser = client.getCurrentUserInfo();
  const videoElement = await stream.attachVideo(
    currentUser.userId,
    VideoQuality.Video_360P
  );
  document.getElementById('my-video-container').appendChild(videoElement);
}
```

Capturing and displaying are separate steps. `startVideo()` begins capture, and `attachVideo()` supplies the element that the teacher sees.